# Shift handover: MCP tunnel client, overnight

Notes for the morning engineer on our Claude Enterprise MCP tunnel. All lines come from the tunnel client's log, where `relay` stands for Anthropic's tunnel endpoints.

**Closed, no action taken**

- A few `relay disconnected, reconnecting` lines appeared. Anthropic may drop a connection whenever it needs to, its own deployments included, and the client reconnected while other connections carried new requests. I would have escalated if `attempt` had kept climbing, if every connection had been down longer than 1 minute, or if a pod had stopped being Ready. None of that occurred.
- `HTTP 503 Service Unavailable` and `authentication service unavailable` showed up briefly. Both call for waiting until the client retries. I did not rotate the token, since a new one doesn't help with either.

**Open, install behind the forward proxy**

- It first logged `certificate signed by unknown authority`. The fix is the forward proxy setup, starting at **Choose what the forward proxy inspects**. At **Continue the deployment**, pick the case for a running stack. That is done.
- It now logs `HTTP 403 Forbidden`. Please don't request a new token, because it won't clear a 403. Go through each restriction that the organization uses:
  1. Check whether the install's egress address is on the IP allowlist. An Owner has to add it if it is missing.
  2. Check that the forward proxy allows WebSocket upgrades.
  3. If the forward proxy has a Tenant Restrictions list, check that it includes the tunnel's organization.